Marcus, a freelance web developer, kept getting a `403` in Claude Code after pointing it at Amazon Bedrock's Mantle endpoint with `CLAUDE_CODE_USE_MANTLE`. His AWS credentials were valid, and the message didn't mention any permission he was missing. He spent an afternoon adding policies to his role without result.

The wording of the error explains why. When a Mantle `403` names no IAM action and the credentials are valid, the AWS account itself hasn't been granted access to the model being requested. The path forward is to contact the AWS account team and ask for access to that model.

The other case looks different: if the error names a `bedrock-mantle:` action, granting that action to the IAM identity is the fix.